`omitClaudeMd`, set to `true` in a Claude Code subagent's frontmatter, starts the subagent without the user, project and local CLAUDE.md files in its initial context. It fits subagents that get all they need from the delegation prompt. Managed policy files still load, except for managed subagents. Claude Code ignores the field when the agent runs as the main session agent via `--agent` or the `agent` setting. It requires Claude Code v2.1.271 or later.

```yaml
---
name: repo-auditor
description: Audits a large repository and reports what it finds
omitClaudeMd: true
---
```